Dmitri manages identity for a software company that makes every employee reach Claude through the company's central login. When he learns that developers are using their Claude accounts to get into a diagramming tool, he worries this gives them a side door around that central login.

It doesn't. Signing in to other apps with Claude, in beta on Team and Enterprise plans, doesn't bypass single sign-on (SSO), the arrangement where users log in through the organization's identity system. If the organization requires SSO, users still log in to Claude through it. That requirement covers the login to Claude. If Dmitri also wants SSO enforced in the diagramming tool, he has to configure that in the tool's own admin settings.